To cut storage, the maintainers of a calendar-booking MCP server plan to record spans only when Claude's call brings trace context, treating its mere presence as the signal to record.

Presence is the wrong test. With OpenTelemetry, the Claude API adds a W3C `traceparent` to `params._meta` of MCP requests such as `tools/call` in two cases: the API request has a `traceparent` header, or a destination (an endpoint configured to receive API spans) receives the request's spans. A header whose sampled flag is off still leads to a `traceparent` being sent, and the API leaves the flag as it was. The booking server should read the sampled flag in the value and base its recording decision on that. This applies to servers connected with the Messages API's MCP connector or with the Managed Agents MCP connector.